During testing of a virtual book-club app, a QA tester files two bugs. A member who arrives late never shows up on screen, and a member who turns on her camera halfway through stays invisible. The developer had drawn the participants once, at the start.

Rendering in the Zoom Video SDK is event-driven, according to the session lifecycle reference in the partner-built Zoom plugin from Anthropic's knowledge-work-plugins repository. The app updates what it shows in response to events during the session. The reference names three things to do:

- Listen for join/leave events.
- Listen for peer video state changes, where peers are the other participants in the session.
- Attach or detach video elements when peers start or stop video.

For the book club, the join/leave listener addresses the late arrival. The video state listener, combined with attaching an element when a peer starts video, addresses the mid-session camera.